An internal enablement manager has watched mandated tools sit unused, and she asks how a new coding assistant might spread without an order from leadership.

At Money Forward, a Japanese cloud-based financial software company, Claude Code spread from the bottom up. Anthropic's case study explains that the company trialed the tool with a small group of engineers and gave the trial a public channel. The trial was visible across the company, so any employee could follow along.

When trial members shared their results, more than 200 engineers from teams outside the trial requested access. The case study gives the reason: engineers pulled Claude Code into their workflows because they saw their peers getting real productivity gains. The mechanism the manager can study is a small trial whose results everyone in the company could read.